**Device policy alongside admin console policy**

An endpoint engineer pushes Claude Code managed settings to a group of lab workstations. Her company also has managed settings in the claude.ai admin console, and she needs to know whether three keys on the devices still count when both exist.

Claude Desktop v4.4212.0 (2026-10-29) changed this for three settings in a device's Claude Code managed settings, meaning `managed-settings.json` or its MDM or HKLM policy:

- `disableBrowserExternalNavigation`
- `browserExternalPageTools`
- `remoteControlAtStartup: false`

The release made them apply even when the claude.ai admin console also has managed settings. For `remoteControlAtStartup`, the change named the value `false` specifically. The engineer can keep these keys in the workstations' `managed-settings.json`, MDM policy or HKLM policy and update Claude Desktop to v4.4212.0 or later, without removing anything from the admin console.